Priya's Claude Code session tries to save a large report to Google Cloud Storage and gets a 403. She starts checking bucket permissions until she reads the body, which begins `request refused by the agent proxy, not by Google:`.

The refusal came from her organization's self-hosted Agent Proxy, which handles the session's requests. One cause is a call with a Google Cloud service account key: the proxy sends the key's access token only on some Cloud Storage JSON API and BigQuery calls. The rest of the response body gives the reason and says what to do, so she should read it to the end. For uploads, one rule is fixed: the proxy refuses resumable uploads, so she has to set her storage client to upload in one request.